**What the tool runner handles internally**

The tool runner, the Claude SDK helper that runs the tool-use loop (`client.beta.messages.tool_runner()` in Python, under the beta namespace), takes care of error wrapping, result formatting and conversation management. A tool function given to it can raise an exception directly. The developer writes no `try`/`except` around the call and builds no `tool_result` block by hand. This Python tool raises `ValueError` and leaves the wrapping to the runner:

```python
import json

from anthropic import beta_tool


@beta_tool
def create_calendar_event(title: str, attendees: list[str] | None = None) -> str:
    """Create a calendar event with attendees.

    Args:
        title: Event title.
        attendees: Email addresses to invite.
    """
    if attendees and len(attendees) > 10:
        raise ValueError("Too many attendees (max 10)")
    return json.dumps({"event_id": "evt_123", "status": "created", "title": title})
```